A front-end developer adapting a stock report for her firm has loaded a charting add-on from a content delivery network and wants to know whether including the script tag is enough for the earnings-date lines.

In the S&P Global earnings-preview-beta report template (anthropics/financial-services), it is not. The template loads Chart.js 4.4.7 and chartjs-plugin-annotation 3.1.0 from the jsDelivr CDN, and its comments say the CDN-loaded annotation plugin must be explicitly registered. The plugin is available as a global once its script tag loads, so the template registers it at the top of its script block:

```js
if (window['chartjs-plugin-annotation']) {
  Chart.register(window['chartjs-plugin-annotation']);
}
```

The `if` check runs the registration only when that global exists. The template's notes mark as critical that registration happen before any chart is created, so she should keep this code ahead of the chart calls.